The Research Desk is a hands-on workshop for Claude Managed Agents, kept in the `research-desk/` directory of the GitHub repository anthropics/cwc-workshops. That repository holds materials from Anthropic-run Code with Claude workshops. Participants build an equity research desk whose agents read SEC filings with `edgartools`, and the desk sits behind a self-hosted web console. The code is workshop sample code: it is not maintained and is not accepting contributions.